Not every CLI is a compiled program. Hana's backup utility is a shell script, and she wonders whether a plain script can suggest her official-marketplace Claude Code plugin when Claude runs it.

It can. Claude Code looks for a one-line `<claude-code-hint />` tag on stderr and responds by showing the user a one-time install prompt. A few lines of shell write the tag when the `CLAUDECODE` variable is non-empty, redirecting it to stderr with `>&2`:

```shell
if [ -n "$CLAUDECODE" ]; then
  printf '%s\n' '<claude-code-hint v="1" type="plugin" value="example-cli@claude-plugins-official" />' >&2
fi
```

In place of `example-cli`, Hana puts her plugin's name as it appears in the official marketplace. Claude Code sets `CLAUDECODE` in all versions; IDE extensions also set it in integrated terminals, where a manual run of her script would print the tag too.